An IT administrator at a publishing house is handing a per-employee Claude usage script to a new analyst, Mei. She asks what credential the script needs and where to put it in the request.

The script calls the Claude API's Get Per-User Token Usage endpoint, `GET /v1/organizations/analytics/user_usage_report`. A request authenticates by sending the API key as a bearer token, here read from an environment variable:

```bash
curl -G https://api.anthropic.com/v1/organizations/analytics/user_usage_report \
    -H "Authorization: Bearer $ANTHROPIC_API_KEY" \
    -d 'starting_at=2026-09-01T00:00:00Z'
```

Two conditions apply. The key needs the `read:analytics` scope, and the organization must be on a Claude Enterprise plan. Mei should confirm both before looking for bugs in the script. The endpoint is a legacy report, so any new integration she builds should use `GET /v1/organizations/analytics/usage` in the Usage and Cost Analytics API instead.